An operations manager at a regional insurer has been asked to spread AI tools from one small team to the whole business. He does not want to invent a plan from nothing and would like a method shaped by work with large organizations.

"The Enterprise AI Transformation Guide" from Anthropic offers one. According to the guide, Anthropic developed a three-step approach to driving enterprise AI transformation at scale, and Anthropic describes that approach as "proven." It was developed while working alongside industry leaders such as Cox Automotive, Thomson Reuters and NBIM. The word "proven" is Anthropic's own characterization, which he can note when he presents the approach to colleagues. The guide is listed as a 33-minute read on claude.com.